If any part of an object's encrypted content is still inside its retention period of up to 28 days from the request, that object hasn't yet met Anthropic's condition for deletion from a Claude Platform customer's Amazon S3 bucket. The condition is met only when all of the content is past the period, and even then old versions and some objects stay longer. The content in question is Sealed Safety Data (encrypted prompts, responses, and model reasoning) from Enterprise Frontier Safeguards, a beta feature.